A Python tool for a veterinary supply shop turns emailed orders into objects with the Claude SDK's `client.messages.parse()` and structured outputs. It crashes on one email because `parsed_output` is `None`, although no exception came from the helper itself.

This can happen at `schema_enforcement_failed`, the stop reason that models later than Claude 5.5 can give when a response doesn't match its schema. If `content` has no `text` block, `parsed_output` is `None` in Python and `null` in TypeScript. The remedy is to check the stop reason before reading `parsed_output` and to use JSON output only at `end_turn`.

The shop's streaming path has a related trap. In both SDKs, a stream helper's final message can end with a `tool_use` block whose `input` is incomplete. Tools should run only when the stop reason is `tool_use`, so that block is discarded with the rest of the response.